**What counts as "one session" on a user's machine?**

*New to the Compliance API. Is a record one app launch, one day, one task? We also have a Claude Science conversation that seems split in half.*

The unit is the client's session ID. Each local session record (a Claude Enterprise session running on a user's machine) corresponds to exactly one client session ID. Opening a new conversation in the client starts a new record, and so does clearing the conversation's context, so a single task can span several records.

The split you noticed is expected behavior. A Claude Science conversation that continues across some app updates appears in `GET /v1/compliance/apps/sessions/local` as two sessions.